# The Opening Sequence of the ip-legal Cold-Start Interview

The cold-start-interview skill, which sets up the ip-legal plugin in Anthropic's claude-for-legal repository, follows a fixed order in its early questions.

**First, the role question.** Claude asks who will use the plugin day to day.

**Next, the practice mix.** This question, about which IP subject matters the user works in, comes right after the role question and before anything else. Its answer branches the rest of the interview: the full version goes to an IP generalist, and a 3-minute version goes to a specialist. The skill's reasoning is that "a well-scoped 3-minute interview with the right fields filled in is worth more than a 15-minute interview with seven placeholders the user skipped because they don't apply."

**Then, the connector check.** Claude is told to find out what is actually connected rather than what is configured. A connector that appears in `.mcp.json` is merely available; it is connected only when it is actually responding. The skill cautions that mixing up these two states destroys trust.

**Later, the written profile.** The practice profile is the file `~/.claude/plugins/config/claude-for-legal/ip-legal/CLAUDE.md`. The mix chosen earlier is stored there in the `## IP practice profile` section under `Practice area mix:`. A user who selected "Patents (prosecution)" and nothing else receives a patent-prosecution profile in which the other areas are explicitly marked "N/A", rather than a generic profile with placeholders in every section.